**Choosing between availability and inspection during a verdict outage**

To keep requests and files moving without inspection while an AI security server is unreachable or timing out, a Claude Enterprise organization sets the Inference hooks **Mode** under **Failure handling** to **Allow the request**. To halt inference and refuse files instead, it picks **Block the request**. Neither is absolute for files. A file may be refused in certain failures whichever option is set, even when file checks (beta) are off. In the other direction, when Anthropic can't read whether the organization may use the feature, **Block the request** lets a file through unchecked and skips the size limit.